**Q: Which models came with the Claude Team plan at launch?**

The full Claude 3 model family, including Opus, Sonnet and Haiku. When Anthropic launched the Claude Team plan on May 1, 2024, it presented these as a suite of models tailored for different use cases, available to teams and business users on the plan. The stated purpose of offering the whole family was choice: a team could pick the model best suited to its specific business needs. This lineup describes the plan as Anthropic announced it on May 1, 2024.